**Briefing: Data Discipline in the S&P Global Tear-Sheet Skill**

**Subject.** This briefing covers how the tear-sheet skill, part of the S&P Global partner-built plugin in the repository anthropics/financial-services, instructs Claude to retrieve and protect the numbers behind a company profile.

**Where the data comes from.** Retrieval happens in Step 3 of the workflow through the Kensho LLM-ready API, another name for the S&P Global MCP tools. The tools return company information, financial data, market data, consensus estimates, earnings transcripts, M&A transactions and business relationships.

**How it is preserved.** Before any query, Claude runs this command:

```bash
mkdir -p /tmp/tear-sheet/
```

Writes are not deferred. As soon as a query step finishes, its results go into the intermediate files specified by the query plan in the audience's reference file. The skill's stated reason is that "data written to disk is protected from context degradation in long conversations."

**How much history is pulled.** A tear sheet displays 3 years of financials, yet the skill always retrieves 4 fiscal years. Year-over-year revenue growth for the first displayed year depends on the year before it. If that earliest year were absent, the growth cell would read "N/A", which looks like missing data rather than a design choice.

**When "N/A" is the right label.** Incomplete results call for another tool or a narrower query, such as turning to the segments tool when segment detail is absent from the company summary. A figure still unavailable after a targeted retry is labeled "N/A" or "Not disclosed." Claude must never fabricate it or estimate it from training knowledge.